A frontend developer tells Claude, "always use pnpm, not npm", and then opens the project's instruction file expecting a new line. Nothing has changed there, and she wonders where the request went.

In Claude Code, asking Claude to remember something saves it to auto memory, the notes Claude keeps for itself across sessions. A request such as "remember that the API tests require a local Redis instance" goes to the same place. CLAUDE.md, the file of persistent instructions that people write, is a separate destination. To get the pnpm rule into it, she has two routes. She can name the file in her request, as in "add this to CLAUDE.md", or she can run `/memory`, select the file and edit it herself.